**New to this. If I send a plain request with no special options and Claude refuses, what happens next?**

The request stops, and nothing retries it. On the Claude API, a refusal fallback (running a refused request on a different model) is opt-in, so a call that hasn't asked for one ends with the refusal. In the PHP SDK you will see `stopReason` set to `'refusal'`, with a `stopDetails` object describing it.

To get a fallback, you have to set it up. One way is the server-side `fallbacks` parameter, a beta feature passed to `$client->beta->messages->create()` with the header `server-side-fallback-2026-07-01`. For providers without server-side support, the PHP SDK offers `RefusalFallbackMiddleware`, except on `MantleClient` and `Foundry\Client`, where you write the retry yourself.